# The stored domain: where an MCP tunnel keeps it and when to remove it

At its first run, the setup component of a Claude Enterprise MCP tunnel saves the tunnel domain and ID, and it can't check the domain. For installs whose server certificate setup issued, correcting either value means removing the stored domain and running setup again. The location and the rerun differ by tool. A research preview tunnel qualifies only on release 3.0.0 or later.

**Helm.** The domain is the `tunnel-domain` key in the `mcp-tunnel` Secret (use your install name if it differs):

```bash
kubectl -n mcp-tunnel patch secret mcp-tunnel -p '{"data":{"tunnel-domain":null}}'
```

Until setup passes, new pods can't start. Have the `helm upgrade` command ready before you patch, and run it without delay.

**Argo CD.** The patch is the same, and so is the urgency. In place of `helm upgrade` with `--set setup.force=true`, start a full sync immediately, leaving `setup.force` out.

**Docker Compose.** The domain is a file on the first host, removed from the deployment directory:

```bash
sudo rm data/tunnel-domain
```

Run setup at once. With no setup token for the correct tunnel, the whole command is `docker compose run --rm -T setup`.

**The exception.** On Docker Compose, the stored domain stays in place when the only wrong value is on an added host, meaning a host added from the first one. Setup doesn't run in that case. Correct `.env` on the affected host, store a connect token there if the ID is new, and copy the first host's certificate to that host alone. The copy applies the change.